**AWS, Google Cloud, Microsoft or direct**

Three AWS-related routes (Amazon Bedrock, Amazon Bedrock (bedrock-runtime) and Claude Platform on AWS), two Google routes (Claude Models on Google Cloud, in Anthropic-managed and Google-managed forms), Microsoft Foundry and the Claude API itself all give stable support for letting Claude work through a problem before it replies. The feature in question is thinking. On zero data retention (ZDR), thinking is marked eligible, although Covered Models are subject to restrictions.